Whenever a regional manager at a gym chain asks how many corporate deals are close to signing, Claude receives the table layouts for billing and ad campaigns too, because the developer put every department's schema in a single file. Most of those tokens have nothing to do with the question.

Agent Skills, which package instructions and reference files for Claude behind a main `SKILL.md` file, have a pattern called domain-specific organization for Skills that span several subject areas. The developer gives each domain a file of its own and lets `SKILL.md` point to each one. Since Claude reads additional files only as needed, a question about sales metrics requires only the sales-related schemas, and the finance and marketing data stay unloaded. Two benefits follow: token usage remains low, and the context stays focused on what the manager asked about.